**Claude Opus 4.6, Sonnet 4.6 and Mythos Preview in the Anthropic TypeScript SDK**

Claude Opus 4.6 was added to the Anthropic TypeScript SDK in version 0.73.0 (2026-02-05), together with adaptive thinking. Version 0.74.0 (2026-02-07) enabled fast mode for `claude-opus-4-6`. The model `claude-sonnet-4-6` was released in version 0.75.0 (2026-02-17), and support for `claude-mythos-preview` was added in version 0.84.0 (2026-04-07).